The organizer tool for a local running race must print each entrant's name on a bib and email a start time. Entrants register with their Claude accounts, and the developer needs to know what to ask for.

Signing in with Claude (a beta) has four scopes, and both client types can request any of them:

- `openid` gives an ID token that identifies the person who signed in.
- `email` adds the person's email address to the ID token.
- `profile` adds the person's name to the ID token.
- `offline_access` gives a refresh token, once **Offline access** is turned on in the app's **Permissions** tab.

Both `email` and `profile` need `openid`, so asking for either one alone isn't enough. For bibs and start-time messages, the `scope` value is:

```
openid email profile
```